When Anthropic has verified the identity of a plugin's developer, the Claude marketplace shows the developer tier Verified on that plugin's listing. MakeBox AI is one such developer. Its plugin for connecting Telegram bots to Claude for drafting and publishing carries the Verified label and appears in the marketplace under the name MakeBox Telegram Bot MCP.